**We built our own worker, and it runs straight on a VM without containers. Will pausing the agent kill what it's running? Self-hosted Claude Managed Agents.**

You can't rely on it. The sandbox images that ship with the release usually end a running command at once, or within about 30 seconds if the worker still responds. Other workers, such as yours, can finish the command.

Background processes are the larger gap in your setup. Normally they run until the session's container or pod ends. When a worker runs outside a container or pod, they can keep running even after the worker itself ends. Stop the sandbox yourself, and for the commands that were running, check whether the last tool calls took effect.